**New here. A project called "Ask" plus our company name showed up in my Claude sidebar. What do I do with it?**

That is enterprise search, the project on Team and Enterprise plans that lets Claude look through your organization's tools. For your first use, click the "Ask {org name}" project in the sidebar and follow the guided onboarding flow, which walks you through connecting the recommended services. Then authenticate with the services you want searched, such as Slack, Google or Microsoft 365. Each additional connector you enable makes the search results more comprehensive. Once you've authenticated, start asking Claude questions about your organization's knowledge.